**What a rule reaches and what it leaves alone in the desk_agent manual**

The fictional Acme Insurance manual in the desk_agent eval (anthropics/claude-cookbooks) limits the scope of several rules in its desk settlement procedure. The table sets each rule's reach against the cases it excludes.

| Rule | Reaches | Does not reach |
|---|---|---|
| Deductible (9.6, 9.7) | The vehicle amount | Rental, or towing, which is paid per section 3.9 |
| 30-day fraud indicator (9.9) | Policy inception date and "limits increased" change log entries, each counted from the date printed | A reinstatement |
| "Damage inconsistent with described facts" | An appraiser's statement in the file notes, or two or more estimate lines removed under 9.4 item 1 | The desk assistant's own view of the estimate |
| Police report indicator | Theft, vandalism and hit-and-run losses | Other causes of loss |
| Financial distress indicator | What the section 5.1 row names | A lapse for non-payment |
| Owner-give-up trigger (5.2) | A stolen vehicle that has been recovered | A repossession notice on its own |

Item 1 of step 9.4 is the area check, which removes catalogue lines outside the damage areas that the appraiser confirmed.

Step 9.9 uses both the indicators scored from the 5.1 table and the mandatory triggers listed in section 5.2, and a repossession notice shows the difference between them. By itself it is the 1-point financial distress indicator and is not a trigger. Of the 5.2 triggers, a desk file can settle just two. One is the Watch List trigger. The other is the theft or fire total loss trigger, met when step 9.5 tests a theft or fire loss as a total loss and the ACV, the vehicle value computed in 9.5, is above $25,000.